Some TypeScript applications reach the Claude API with raw HTTP requests or a client other than the Anthropic SDK, yet still want the API spans attached to their own OpenTelemetry traces. Such code places the trace context of the currently active span into the outgoing request's headers itself. Using `@opentelemetry/core` together with `@opentelemetry/api`, it does so by calling `inject` on a `W3CTraceContextPropagator`.

```typescript
// headers: the request headers to send to the Claude API
const propagator = new W3CTraceContextPropagator();
propagator.inject(context.active(), headers, defaultTextMapSetter);
```